`anthropic.BetaSessionNewParams` is the Go SDK struct given to the beta method `client.Beta.Sessions.New`, and its `Resources` field attaches GitHub repositories to a Claude Managed Agents session at creation. The field sits next to `Agent` (an agent that already exists), `EnvironmentID` and `VaultIDs` (the vaults that hold MCP server credentials).

```go
session, err := client.Beta.Sessions.New(ctx, anthropic.BetaSessionNewParams{
    Agent:         anthropic.BetaSessionNewParamsAgentUnion{OfString: anthropic.String(agent.ID)},
    EnvironmentID: environment.ID,
    VaultIDs:      []string{vault.ID},
    Resources: []anthropic.BetaSessionNewParamsResourceUnion{
        {
            OfGitHubRepository: &anthropic.BetaManagedAgentsGitHubRepositoryResourceParams{
                URL:                "https://github.com/org/repo",
                MountPath:          anthropic.String("/workspace/repo"),
                AuthorizationToken: "ghp_your_github_token",
            },
        },
    },
})
```